Not every Claude API client in a traced PHP program has to emit OpenTelemetry spans. A batch script might keep one client whose calls are traced and a second whose calls would only add clutter. The Anthropic PHP SDK handles this at construction time, one client at a time: the client that should stay silent is created with the named argument `openTelemetry: false`.

```php
use Anthropic\Client;

$client = new Client();
$quietClient = new Client(openTelemetry: false); // spans off for this client
```